**Thinking about failed test output in the middle of a loop**

An agent runs a test tool, gets back a failure, and would benefit from reasoning before its next step. In the Claude API, the deprecated extended type reasons before the first call every time but needs a beta to reason at this later point. The other type reasons after a result whenever the result calls for it, on every model that offers the type, and before the first call when the request calls for it. That type is adaptive thinking.